Reviewing a junior colleague's pull request, engineering lead Rafael notices that the events app builds its credential for embedded Zoom meetings in the browser, with the secret written into the front-end code. He wants to know whether to approve it.

The credential is an SDK JWT signature, the signed token that authenticates Zoom's Meeting SDK and Video SDK. Among its best practices, the authentication reference in the partner-built Zoom plugin for Claude, in Anthropic's knowledge-work-plugins repository, says "Generate server-side" and pairs it with the recommendation "Never expose secrets in client code".

Front-end code that runs in the browser is client code, so the pull request goes against that recommendation. Rafael asks for two changes: remove the secret from the front end, and move signature generation to the app's server.